**What did cache reads on `claude-opus-5` cost in September 2026? (Python)**

The answer sits in a single row, the one with model `claude-opus-5`, cost type `tokens`, and token type `cache_read_input_tokens`. It is one of eight rows returned for that model: five for token types and three for `web_search`, `code_execution`, and `session_usage`. Fetch it from Claude Platform's Usage and Cost Analytics API (beta) with the Python SDK's `cost.list`; the printed amount is in cents.

```python
import anthropic

client = anthropic.Anthropic()

for row in client.beta.organization.analytics.cost.list(
    starting_at="2026-09-01T00:00:00Z",
    ending_at="2026-10-01T00:00:00Z",
    group_by=["model", "cost_type", "token_type"],
):
    if (
        row.group.model == "claude-opus-5"
        and row.group.token_type == "cache_read_input_tokens"
    ):
        print(row.cost.amount)
```